**Suppose slide creation fails in k12-check-for-understanding. Claude is supposed to explain that the slides broke and then stop, right?**

No. Anthropic's k12-check-for-understanding skill defines a fallback for that case. If the slide deck can't be created or written, the skill tells Claude to write both `.html` files the way `references/output.md` specifies, so the teacher still receives the check and the guide as files. It also tells Claude not to mention slides at all in that situation. The file names, styles and HTML templates in `references/output.md`, which apply only to the file path, are what Claude follows for this output.